An aquarium's exhibit-guide agents run on Kubernetes, and a contractor writing the upgrade steps needs to target components without copying pod names by hand.

Resources of self-hosted Claude Managed Agents carry the label `anthropic.com/role`. The shutdown commands for an upgrade select on three values: `server`, `dispatcher` (the component that manages sandboxes), and `sandbox`. The first use is finding the name of the server's Deployment:

```bash
server=$(kubectl -n cma-server get deployment -l anthropic.com/role=server -o jsonpath='{.items[*].metadata.name}')
echo "$server"
```

Empty output is a reason to stop and check that `kubectl` points to the right cluster. Later steps use the same pattern. For example, `kubectl -n cma delete pod -l anthropic.com/role=sandbox` ends the sandbox pods once the dispatcher has stopped.